Composer, the Claude-powered AI agent on Vapi's voice agent platform, was rearchitected on its way to production. Dev Seth, Vapi's Manager of Product Engineering, said: "Our first version was a single giant system prompt with tools bolted on." By his account, that prompt consumed more than 50 percent of the context window before a single user message came in. Vapi replaced it with a modular architecture made of a runtime router, a shared chat kernel and a pluggable UI shell. Adding Composer to a new product surface then dropped from around 700 lines of frontend code to around 30.